A product spec for a no-account, link-based bill-splitting app is what comes out of a brainstorm conducted as an interview. That exercise opens Anthropic's How We Claude Code workshop: it is phase 1 of three, and its material is kept in the `phase-1-exploration/` folder within the anthropics/cwc-workshops repository on GitHub.